# Lint rules for code that builds Claude API requests

A team can encode these rules in its review tooling for agents on models with preserved thinking (Claude Fable 5.2, Claude Mythos 5.2, Claude Fable 5.1, Claude Mythos 5.1, Opus 5.5+, Sonnet 5.5+, Claude Haiku 5.5). On these models a `thinking` block stays valid only while the conversation before it is replayed as it was sent. The Python snippets use the application's own variable names.

**Rule 1: no mutation of tool input.**

```python
block["input"] = clean(block["input"])   # flagged
args = clean(copy.deepcopy(block["input"]))   # allowed
```

A cleaned copy may drive the tool, while the replayed `tool_use.input` must be the one the API produced.

**Rule 2: no `.strip()` on assistant text bound for history.** Text blocks return untrimmed.

**Rule 3: no dataclass, ORM or "normalize" pass between storage and request.** Such conversions shift interior whitespace, reformat numbers, coerce keys and swap string content for blocks or the reverse. Only a specific listed set of differences passes the check, and a converter's other changes can invalidate earlier reasoning.

**Rule 4: no filtering or regenerating of system messages.**

```python
history = [m for m in history if m["role"] != "system"]   # flagged
```

Once sent, a mid-conversation `role: "system"` message is saved with the transcript and replayed as is. Deleting it, rewording it or recomputing it from current state is an edit. Apply the rule to sub-agent code paths too.

**Rule 5: check the message before an appended system message.** It must be a user message, or an assistant message ending in a server-tool result. Report violations under a separate category: a misplaced system message draws a 400 for its position, which is not a preserved-thinking binding failure.